**`cited_text` is a convenience field produced by parsing**

`cited_text` contains the quoted passage in a Claude API citation, and it is supplied for convenience. Internally, the model emits citations in a standardized format, which is then parsed into the cited text and the document location indices. The field is not counted toward output tokens in the response that delivers it. It is also left out of the input token count when it is passed back in subsequent conversation turns.